**Q: I'm new to administering Claude. Does Anthropic offer ready-made plugins for a legal or finance team, or do we have to build our own?**

Anthropic provides built-in marketplaces, which are collections of plugins for different functions such as legal and finance. On a Team or Enterprise plan with Cowork and Skills enabled, an owner adds them like this:

1. Go to Organization settings > Plugins & skills and open the "Marketplaces" tab.
2. Click "Add," then select "Add marketplace."
3. Select "Browse Anthropic sources."
4. Click "Add" on each marketplace that should appear for everyone in the organization.

Anthropic-built marketplaces are listed under readable names, such as "Knowledge Work," rather than the slug of the underlying repository.